The `create` method on `$client->messages` makes a basic Claude API request in the Anthropic PHP SDK. It takes `maxTokens`, a `messages` array and a `model`, given here as a constant of `Anthropic\Messages\Model`.

```php
use Anthropic\Messages\Model;

$client = new Client();

$message = $client->messages->create(
    maxTokens: 1024,
    messages: [['role' => 'user', 'content' => 'Hello, Claude']],
    model: Model::CLAUDE_OPUS_5_6,
);

$textBlock = array_find($message->content, static fn ($block): bool => $block instanceof \Anthropic\Messages\TextBlock);
echo $textBlock?->text;
```

The returned message holds its blocks in `content`. The last two lines locate the text block among them and print its `text`.